**While adding a connector, Claude popped up "How do you want to sign in?" with two choices. Which do I pick?**

That depends on which login you want to use for the service you're connecting. Select **Continue with Claude** to sign up for the service with your Claude account, or to sign back in with it. For any other login, select **Use a different login**.

The question may not appear for every connector (the link between Claude and an outside app or service); some connectors let you sign up with your Claude account as you connect. During sign-in on the service's page, review the access Claude asks for and approve it to finish the connection.